Sorting replies to campaigns, researching a meeting before it happens, and watching the health of customer accounts were three jobs that OpusClip wanted agents to handle proactively. The B2B revenue team at the AI video clipping company, a Claude Code user, said it was actively building toward one agent for each job: an inbound campaign reply triage agent, a pre-call research agent, and a CSM (customer success manager) account-health watcher. These were described as work in progress, not as finished tools.